Putting `always_ask` on a tool that you want gone leaves the tool in place on a Claude Managed Agents (beta) agent. Each call then waits for your approval, but the tool remains enabled. The other permission policies, `auto` and `always_allow`, don't remove it either, since a policy only controls when an enabled tool runs. The action that takes the tool off the agent completely is disabling it.